Imagine that a turn's opening `navigate` returns an error while two more browser calls wait behind it. A loop written by hand around the beta browser toolset (Anthropic Python and TypeScript SDKs) must not send those two to the browser. It replies to each of them without carrying out the action. With no tool runner in use, the developer's own code is responsible for the halt. The rule of stopping at the first failed call comes from the batch actions requirements of Claude's browser use tool.